A backend developer runs a recipe-planning service in which many subscribers send prompts to Claude. To mark whose request is whose, she has been pasting a subscriber number into the prompt text, which clutters every conversation.

The Claude API has a header for this purpose: `anthropic-user-profile-id`. It carries the `id` of a user profile, which is the API's record of an entity that a platform serves, such as an end-user of its product or a company that it resells Claude access to. Sending the header attributes the request to that entity. Messages requests, Message Batches requests and token counting requests can all send it. In a curl call, she adds one line with the subscriber's profile ID:

```bash
-H "anthropic-user-profile-id: uprof_011CZkZCu8hGbp5mYRQgUmz9"
```